Paying subscribers of a résumé builder should get the best treatment, but free-trial visitors are consuming the company's reserved Claude API tokens. Nobody switched that on for them, which puzzles the team.

No switch was needed. Once an organization holds a Priority Tier commitment (contracted, prioritized capacity, now legacy and no longer sold), its Messages API requests use Priority Tier by default. Opting out is explicit: `service_tier="standard_only"` limits a request to standard capacity. With the Python SDK and a commitment on Claude Opus 4.7:

```python
import anthropic

client = anthropic.Anthropic()

def rewrite(bullet, is_trial):
    return client.messages.create(
        model="claude-opus-4-7",
        max_tokens=1024,
        messages=[{"role": "user", "content": f"Improve this bullet: {bullet}"}],
        service_tier="standard_only" if is_trial else "auto",
    )
```

Trial requests now leave the commitment untouched. Subscriber requests keep `"auto"`, the default, which uses Priority Tier capacity when available and falls back to other capacity when it isn't.